A data analyst named Tomás has tried pasting screenshots of his progress into a chat thread, but each one is stale within an hour because he is still working with Claude Code on the same problem. He wonders whether there is a view of the work that keeps pace with it.

A Claude Code artifact fits that need. Anthropic describes it as a live, interactive web page built from the full context of a Claude Code session. The page draws on the whole session, and it updates as the session works. A screenshot freezes one moment, while the artifact moves along with the task, so a colleague who opens it later sees the updated page. Artifacts were announced in beta on June 18, 2026, for Team and Enterprise organizations.